A staff engineer at an insurance software company suspects that her service's tracing has gaps. The code seems to record plenty, yet she is unsure how much of it shows up in Honeycomb. Comparing the two by hand would mean reading the whole repository.

The `instrumentation-advisor` agent in the Honeycomb plugin, listed in the Claude plugin marketplace, is meant for her case. It is intended for users who want to improve their application's observability, and it works by analyzing their codebase against what Honeycomb actually receives. The agent scans the code autonomously, so she does not have to walk it through file by file.

Nothing in her service is currently broken, which is why this agent suits her better than `honeycomb-investigator`, the plugin's agent for autonomous, multi-step investigation of a production issue.